**Briefing: when a Zoom Scribe batch job goes quiet**

*Basis:* "Common Drift and Breaks", the Scribe troubleshooting guide in the partner-built Zoom plugin, anthropics/knowledge-work-plugins repository. Scribe is Zoom's AI Services product for file and storage transcription, and batch mode is the option advised for large uploads or longer media.

*Situation:* A batch job was accepted, but its outputs never appear.

*Likely causes:* The guide names four. The S3 URI and auth may not match, the STS credentials may have expired, the output layout or URI may be mismatched, or the webhook endpoint may be unreachable if the app relies on callbacks. Inspect the `/jobs/{jobId}` summary, then `/jobs/{jobId}/files`, and review cloud storage permissions.

*If a webhook fails verification:* The current sample pattern relies on two headers, `x-zm-signature` and `x-zm-request-timestamp`, and uses HMAC-SHA256 with a `sha256=` prefix. Confirm three things: the raw body is captured before JSON parsing, the signed string includes the timestamp header, and the shared secret matches the job notification config.

*If the API calls themselves fail authentication:* Credentials that look correct can still be rejected. The guide's candidates are a wrong credential pair from the portal, an expired JWT, Build-platform credentials mixed with non-Build Zoom app credentials, and a valid-looking key/secret pair that lacks authorization for AI Services Scribe.

*If the health check passes anyway:* A check can report that credentials exist when the environment file only contains literal placeholders like `${ZOOM_API_KEY}` or `${ZOOM_API_SECRET}`. The guardrail is to accept real values only, never unresolved shell placeholders, and to stop early with a clear credential error before any Zoom call is attempted.